**Mixed authorship inside one history**

One Claude API history may hold reasoning from Claude Fable 5 on early turns and from Claude Fable 5.1 on later ones. Each `thinking` block carries a record of its own author, so the API can decide block by block whether the current model is able to read it. The same record covers the conversation record and the thinking block that came before. All three are held in the block's `signature`.